**Which pieces to copy into a new project**

Santiago, a freelance developer, is starting a project in which several Claude agents draft and check marketing copy. He has an example notebook open and wonders how much of it he has to keep.

The Claude Cookbook recipe "Async multi-agent orchestration" (June 2026), which runs on the Anthropic Python SDK and `asyncio`, has a small reusable core:

- `Hub` is the class that gives every agent an inbox and passes messages between them.
- `run_agent` is the function that runs one agent with its system prompt, first user turn and tools.
- `run_team` is the runner for a fixed N-agent team whose members message each other as peers.
- `run_spawn_lead` is the runner for dynamically spawned subagents, where a lead agent creates and dismisses helpers.

Everything else is the developer's own task and tools. A set writer-and-editor lineup points Santiago to `run_team`, while a lead that starts helpers as needed points to `run_spawn_lead`.